# Decision guide: what may an MCP server return from `prompts/list`?

In Model Context Protocol (MCP) specification version 2026-07-28, clients discover a server's prompt templates with the JSON-RPC 2.0 request `prompts/list`. A server that declares the `prompts` capability MUST reply with the prompts that the requesting client can currently use. The table covers how that set may differ between calls.

| Situation | Permitted? |
|---|---|
| The server has no prompts to offer right now | Yes, the set MAY be empty |
| Prompts are added or removed over time | Yes, the set MAY change |
| Callers present different authorization | Yes, the set MAY vary |
| The set depends on which connection is used | No, it MUST NOT |
| An earlier request on the connection alters the set as a side effect | No, it MUST NOT |

Authorization is treated differently from the connection because credentials are per-request input. A server can therefore return only the prompts that the caller's granted scopes permit without relying on connection state.

## When the list is long or requested often

The operation supports both pagination and caching. A client pages by sending the optional `cursor` in `params`, as in `"params": {"cursor": "optional-cursor-value"}`, and the result can name the next page with `nextCursor`. This result uses the specification's example values, with the prompt entry shortened:

```json
{
  "resultType": "complete",
  "prompts": [
    { "name": "code_review", "title": "Request Code Review" }
  ],
  "nextCursor": "next-page-cursor",
  "ttlMs": 600000,
  "cacheScope": "public"
}
```

The fields `ttlMs` and `cacheScope` serve caching, and `600000` and `"public"` are the example's values.